The Safety Case file, which Anthropic writes under `review-cases/` in your Case bucket, gets rewritten when Anthropic reads a valid response file from your team. In the new version, `status.type` is `closed`. The next field to read in that same file is `status.reason`. This applies to Enterprise Frontier Safeguards (beta), where a Safety Case asks your team to investigate a set of messages. The first valid response that Anthropic reads is the one that counts, and it can't be changed afterward.